Fourteen is the total number of tools that Claude is offered for a DevRev workspace through one marketplace plugin. Four of those tools are not named for issues, tickets or enhancements: `get_part`, `hybrid_search`, `get_org_user` and `fetch_object_context`. The other ten are the issue, ticket and enhancement tools. The plugin with this set is DevRev, listed in the Claude marketplace on claude.com.